**Q: I've heard that Claude for Manufacturing won't write or publish a draft in the same turn where it first shows it to me. Is that true?**

Yes, that is what the plugin's `approval-gates.md` tells its skills. The instruction is to show the full draft and then stop. A skill may write or publish only after an explicit yes, and the yes has to be given after the draft was on the screen. The file puts it directly: "The turn that first shows a draft never also writes it." An agreement you gave earlier in the conversation, before you could read the draft, does not count for this purpose.